The Deny on `CreateBatchInference` and `CreateFile`, used for a Claude Platform on AWS workspace that handles Zero Data Retention (ZDR) data, does not touch synchronous inference. `CreateInference`, the IAM action behind `POST /v1/messages`, is separate and is not in the denied list. Leaving it undenied is different from granting it, however. A Deny-only policy confers no permissions, so the principal must also have an Allow policy before it can run inference.